The type `multiagent_20261001` marks a roster declaration in Claude Managed Agents, which runs under the `managed-agents-2026-04-01` beta. It goes inside `multiagent`, a top-level field of `agents.create()` and `agents.update()` that is separate from the `tools[]` list. Within that block, `subagents.predefined_agents` names the agents that the coordinator (the agent that delegates) can hand work to, with room for up to 20 entries. Amazon Bedrock accepts only the older `coordinator` type. In Python, where `reviewer` is an agent created earlier:

```python
multiagent={
    "type": "multiagent_20261001",
    "subagents": {"type": "enabled", "predefined_agents": [reviewer.id]},
}
```